Three Claude API keys live in the environment files of a car-rental company's damage-report tool, and their names say nothing useful. When the nightly run hits a rate limit error, the on-call developer needs to know which team's workspace was drawn down. The current method is a wiki table matching keys to teams, and it is out of date.

The response itself has the answer. The Claude API returns an `anthropic-workspace-id` header containing the ID of the workspace that the API key or access token resolved to, and that is the workspace the request counted against.

Recording this header on every log line replaces the wiki table. It is most useful beside the `anthropic-ratelimit-tokens-*` headers, which show the most restrictive limit in effect: when those values belong to a workspace limit, the ID says whose.